**Decision Guide: Handling a System Named During Claude for Manufacturing Setup**

Step 1 of the `onboarding` skill in the Claude for Manufacturing plugin poses one open question for each of four categories: ERP/invoicing, design/CAD, maintenance/CMMS and documents/mail. No product is suggested, and any name, or none, is a valid reply. These are the decisions the skill sets for Claude.

**Is it a supported connector?** The supported set is Autodesk Fusion (the only one declared in the plugin's `.mcp.json`) plus Microsoft 365, Oracle NetSuite and Infor M3, which are enabled in Claude. If the system is in that set, test it now.

**Is it live?** Count it live only when its tools are present in this session and return. A declaration in `.mcp.json` is not evidence, and neither is someone saying it is set up.

**Live: what gets reported?** Whatever it really returns for this account, without presuming the standard schema. Business data stays untouched, since this is a reachability and shape check.

**Is it the ERP?** A plant runs either NetSuite or M3. Check the record types the plugin uses, then ask the questions in `reference/erp-scope.md` on scope, revision, cost fields and work orders.

**Not live?** Quote the connector's row from the setup-steps table in `../custom-connector/reference/known-systems.md` word for word. Improvised steps are forbidden.

**Did the user ask "did you try connecting it?"** The answer is no, because connector auth is always owner-initiated.

**What gets recorded?** The name and a state (`live (supported)`, `live (custom)`, `file` or `none`) under `### Systems` in the profile.